# Troubleshooting unexpected values from Get Chat Project Usage

This entry covers `GET /v1/organizations/analytics/apps/chat/projects` in the Claude API, which returns per-project chat activity to Claude Enterprise organizations whose API key has the `read:analytics` scope.

**The request for a recent day fails.** Data for the `date` parameter usually lags by one day, and the lag differs between queries. The error message names the latest available day, so retry with that one. Confirm too that the value is a UTC date in YYYY-MM-DD format and is not before 2026-01-01.

**A day's numbers changed after I stored them.** Figures can be revised by a few percent over the following days. Fetch the day again later if you need the updated values.

**Group rows add up to more than the organization total.** This is expected with `group_by[]=rbac_group_id`. A user is attributed to every RBAC group they held at any point during each covered UTC day, so one person can appear under several groups. The rows are not an exclusive partition.

**`user_id` or `rbac_group_id` is missing from the rows.** Each of these fields is present only when the request grouped by that dimension. Add `group_by[]=user_id` or `group_by[]=rbac_group_id` to get it.

**`rbac_group_name` is null.** The group was deleted or its display name could not be resolved. Rely on `rbac_group_id`, which stays the stable key.

**`created_at` and `created_by` are both null.** Normally `created_at` is the project's RFC 3339 creation timestamp and `created_by` is an object with `type` (always `user`), `id` and `email_address`. Both are null for a project that was deleted before attribution was recorded.

**Only `created_by` is null.** The account of the user who created the project no longer exists.